**Odd one: I allowed Anthropic's IPs through to my MCP server and can see Claude's requests landing, yet the connector's OAuth flow still breaks. Our identity provider sits behind a WAF. Could that be related?**

It could well be. Claude's discovery requests to your authorization server come from the same IP range as its requests to your remote MCP server, namely Anthropic's published egress range. A web application firewall (WAF) in front of the identity provider can block those requests and break the flow, even though the MCP server itself is reachable.

Make sure the authorization server's host can be reached from that range too, including the `/.well-known/` paths where it serves its RFC 8414 or OpenID Connect Discovery 1.0 metadata.